A game studio's collector saves the ID of the last activity it read from the Compliance API Activity Feed and resumes from there on each run. It uses no filter, so the team assumes nothing can slip past. Yet an attestation that a colleague made in the morning, a recorded statement about a security control, never reached their monitoring tool.

Forward-only reading explains the gap. A Security posture activity (`org_security_control_attestation_updated`) can become queryable later than the feed's usual 1-minute indexing lag, with a `created_at` already in the past. By then a saved cursor, or an advancing `created_at.gte` lower bound, has moved beyond it. Reading all activity types does not help, since the miss comes from timing.

The studio should re-read a fixed 4-hour window on every run, re-read 15 days once a day, and drop any activity whose `id` is already stored. Deduplication is required because consecutive runs overlap.